**I assumed Python users on Bedrock have to hand-build an `anthropic_beta` field. Is there a shorter route?**

There is. Amazon Bedrock's InvokeModel API does read betas from `anthropic_beta` in the request body, but the Anthropic Python SDK writes them there for you. Call `client.beta.messages.create` on an `AnthropicBedrock` client with a `betas` list and the parameter that belongs to that beta. Compaction on demand shows the pattern:

```python
from anthropic import AnthropicBedrock

client = AnthropicBedrock(aws_region="us-west-2")

response = client.beta.messages.create(
    model="global.anthropic.claude-opus-4-6-v1",
    max_tokens=16000,
    betas=["compact-2026-09-04"],
    messages=[
        {"role": "user", "content": "List three chess openings."},
        {"role": "assistant", "content": "Sicilian, French, and Caro-Kann."},
        {"role": "user", "content": "Compare the first two."},
    ],
    compaction={"type": "summarize"},
)
```

For another beta, swap both the name and the parameter. Models numbered 4.6 or lower need the last major SDK version before API version `2026-10-21`:

```bash
pip install -U "anthropic[bedrock]<2"
```